How can you tell that your sign-in code and your OAuth app work together? With Sign in with Claude (beta), go through the flow yourself using an account on the app's test user list. When Claude asks that account to approve the sign-in, the page should carry your app's name. Afterward, inspect what comes back in the token response. The field that should be there is `id_token`.